One proxy at an architecture firm fronts several internal tools, and a developer wants her new agent to talk to the wiki specifically. She has picked the firm's MCP tunnel in the Claude Console and faces two empty fields.

MCP tunnels (research preview on Claude Platform) route traffic to MCP servers in a private network, and the proxy's routes are subdomains of the tunnel domain. In the **Create session** dialog box for Claude Managed Agents, the two fields identify the server. **Subdomain** takes the subdomain that the proxy's `routes` map sends to the MCP server, for example `wiki`. **Path** takes the path that the MCP server expects, for example `mcp`.

The **Resolves to** line combines both under the tunnel domain, and she checks that it reads like this:

```
https://wiki.abcd1234.tunnel.anthropic.com/mcp
```

That URL is also the one a vault credential is saved for, if her server needs one.